**"XML parsing error: mismatched tag" in an LLM-judged evaluation**

This error was logged on two questions in the recorded end-to-end evaluation of the Claude Cookbook guide "Retrieval augmented generation" (July 2, 2024):

```
ERROR:root:XML parsing error: mismatched tag: line 13, column 2
```

On both questions, the judge, Claude 3.5 Sonnet, had quoted literal tags such as `<thinking>`, `<answer>` or `<examples>` inside the explanation of a verdict that was parsed as XML. Reported accuracy was 1.0000 after 10 questions and 0.9000 after 20, even though the judge wrote `<is_correct>true</is_correct>` for every question from 11 to 20.